An Android engineer at a fitness coaching company, Amara, embeds Zoom calls in her app. Before drawing the in-call menu, she needs to know whether Zoom's AI features are turned on and which of them the call offers.

The Zoom plugin's AI Companion Integration guide in anthropics/knowledge-work-plugins says that Zoom's native Meeting SDKs, for Android, iOS and Desktop, control AI Companion features in embedded meetings through `InMeetingAICompanionController`. On Android it is reached through the in-meeting service:

```java
InMeetingAICompanionController aiController = 
    ZoomSDK.getInstance().getInMeetingService().getInMeetingAICompanionController();

boolean isEnabled = aiController.isAICompanionEnabled();

AICompanionFeature[] features = aiController.getAvailableFeatures();
```

`isAICompanionEnabled()` gives Amara a boolean for the overall status, and `getAvailableFeatures()` returns an `AICompanionFeature[]`. The guide names the features as `QUERY`, `SMART_SUMMARY` and `SMART_RECORDING`, so she can build her menu from the ones that come back.